**A cheap pilot still needs permission**

Low token spend does not excuse an early start. Launching a handful of trial cases against a Claude application while the grading rubric or another design question remains unsettled damages the owner's trust more quickly than it drains the budget. Open questions get resolved first, and then the person who owns the eval states clearly that it may run. That explicit go-ahead is the condition for the first paid call.